**Q: I thought the live stream was the only way to see what happened in a Claude Managed Agents session. Do I have to record every event as it arrives?**

The stream isn't your only record. In Claude Managed Agents (beta), the service keeps a session's event history, and you can fetch that history in full. Events are the messages exchanged between your application and the agent: user turns, tool results and status updates.

So there are two ways to see a session's activity. Server-sent events (SSE) deliver results while the agent works, and the stored history lets you retrieve the whole exchange, for instance to review a lengthy task afterward. Session transcripts persist until you delete them.